Two requests per match recap seemed unavoidable to the volunteer who runs a local football league's website in Ruby: one so that editors can watch Claude write the recap, and another to learn how many tokens such a recap takes.

A single stream from the Anthropic Ruby SDK covers both. The text pieces are printed first, and the finished message is then taken from the same stream object:

```ruby
stream = client.messages.stream(
  model: :"claude-opus-5-6",
  max_tokens: 64000,
  messages: [{ role: "user", content: "Recap a 2-1 home win with a late goal" }]
)

stream.text.each { |text| print(text) }

message = stream.accumulated_message
puts message.usage.output_tokens
```

`stream.accumulated_message` waits for the end of the stream and returns the message with its final usage, including `usage.output_tokens`. The order is fixed: after the stream is consumed, `stream.text` yields nothing, so the printing loop comes first.